# Design note: who does what in a Claude text editor session

An application that lets Claude edit code through the Messages API divides the work in two. Claude chooses the file operations, and the application executes them in its own environment.

**Tool definition.** The text editor tool is Anthropic-defined, so the request can identify it with just `type` and `name`. In the Python SDK:

```python
import anthropic

client = anthropic.Anthropic()
response = client.messages.create(
    model="claude-opus-5-6",
    max_tokens=1024,
    tools=[{"type": "text_editor_20250728", "name": "str_replace_based_edit_tool"}],
    messages=[
        {
            "role": "user",
            "content": "There's a syntax error in my primes.py file. Can you help me fix it?",
        }
    ],
)
```

**File access.** When Claude sends a `view` command, reading the file is the application's job. The contents travel back inside a `user` message, in a block of this shape:

```json
{
  "type": "tool_result",
  "tool_use_id": "<id of the tool_use block>",
  "content": "<file contents>"
}
```

**Conversation state.** The follow-up request lists the same `tools` again. Its `messages` contain the user's original prompt, then the assistant turn that held the `tool_use` block, then the tool result. The application therefore keeps the earlier turns, along with the `id` of the call it is answering.

**More than one round.** In the `primes.py` syntax-error example, `claude-opus-5-6` makes two calls in sequence. It issues `view` to read the file, and after seeing the contents it issues `str_replace`, the command that exchanges one string for another. The edit turns `for num in range(2, limit + 1)` into `for num in range(2, limit + 1):`, supplying the colon that was absent. The application should be ready for a further tool call after it returns a result.